Workspace pairing and restrictions is the group of Claude Tag admin settings that limits where and for whom Claude operates in Slack. It covers which Slack workspaces are paired, whether DMs are allowed, guest-channel behavior, which channels Claude can search, and who can invoke Claude. It also covers whether Claude is on in each scope (a channel, a workspace, or the organization) and each scope's **Claude Tag version**. Some Team plan organizations get a single on-or-off switch in place of the per-scope settings.